**A new sign-in with `offline_access`: timing of the cutoff**

A new sign-in with Claude (a Beta Service) can end the same person's earlier tokens when two conditions hold for both sign-ins: each includes `offline_access`, and each has only sign-in scopes (`openid`, `email`, `profile`, `offline_access`). The two token types stop at different times. The earlier refresh token stops working at the code exchange, and the earlier access token follows within a few minutes. Tokens on another device are included.